When user-added attachments silently stop downloading in sessions on a Claude Code self-hosted runner (Team and Enterprise public beta), check whether the wrapper script rebuilds the environment of the child Claude Code process. Those downloads depend on shell subprocesses locating a per-session file with an up-to-date session JWT, which they use for the `Authorization` header. Handing off with `exec` keeps the file's absolute path in the environment, while a rebuilt environment has to include it explicitly. The path is stored in `CLAUDE_SESSION_INGRESS_TOKEN_FILE`.